**Reading plugin settings from a bash hook**

The `plugin-settings` skill in Anthropic's plugin-dev toolkit gives Claude Code bash hooks a fixed order for reading settings. The script sets the state file path, exits with status 0 if the file is missing because the plugin is not configured, parses the YAML frontmatter, and exits with 0 again if `enabled` is not `"true"`. Only then does it use other settings. The complete working example is `examples/read-settings-hook.sh`.

```bash
STATE_FILE=".claude/my-plugin.local.md"

if [[ ! -f "$STATE_FILE" ]]; then
  exit 0  # Plugin not configured, skip
fi

FRONTMATTER=$(sed -n '/^---$/,/^---$/{ /^---$/d; p; }' "$STATE_FILE")
ENABLED=$(echo "$FRONTMATTER" | grep '^enabled:' | sed 's/enabled: *//' | sed 's/^"\(.*\)"$/\1/')

if [[ "$ENABLED" != "true" ]]; then
  exit 0  # Disabled
fi
```